A general counsel at a private company wants a stack of contracts reviewed into a grid. Her team lives in Google Workspace, although some colleagues still open everything in Excel, and she wonders which kind of spreadsheet she will get.

The tabular-review skill in the corporate-legal plugin of Anthropic's claude-for-legal GitHub repository includes a Google Sheets output spec written for teams on Google Workspace. It keeps the same structure as the skill's Excel output, with the same sheets and the same meaning for each, but it uses mechanics native to Sheets. When both the Excel path and the Sheets path are available, the spec instructs Claude to ask the user which format they prefer rather than guess from its environment. In her case, the choice between the two formats is hers to make.